A restaurant review analyzer wants a star score between 1 and 5 and at least three highlights per review. Its schema also points to a shared definition hosted at a web address. The Claude API rejects the request.

Three unsupported features of Claude structured outputs are involved, and each returns a 400 error with details:

- Numerical constraints such as `minimum`, `maximum` and `multipleOf`
- Array constraints beyond `minItems` of 0 or 1
- External `$ref`, for example `'$ref': 'http://...'`

The star score can become an `enum` of the numbers 1 through 5, which the output matches exactly. The highlights array can demand one item with `minItems` of 1, leaving the count of three for the application to check. The shared definition can be copied into `$defs`. Most SDK helpers can also transform a schema that uses unsupported constraints.